**Access request ticket: permissions to build an EFS bucket on Google Cloud Storage**

**Purpose.** Create a Cloud Storage bucket as customer-owned storage for Enterprise Frontier Safeguards (EFS, in beta). Our organization uses Claude Models on Google Cloud (Anthropic managed).

**Item 1: roles on the Google Cloud project.** Grant the engineer either Project Owner or this complete set:
- `roles/storage.admin`
- `roles/cloudkms.admin`
- `roles/iam.roleAdmin`
- `roles/serviceusage.serviceUsageAdmin`

Without Project Owner, all four are required.

**Item 2: a role on the Google Cloud organization.** Changes to organization policies need `roles/orgpolicy.policyAdmin`, held on the organization. Approving Project Owner under item 1 doesn't settle this item, because Project Owner doesn't include that role.

**Item 3: an Organization Admin.** This person gets the setup file from the Claude Console and connects the bucket. On Claude Models on Google Cloud (Anthropic managed), an Organization Admin is someone with `roles/claude.admin` on the Google Cloud project whose organization will use the bucket.

**Item 4: software.** Install Terraform 1.9 or later and the Google Cloud CLI.

**Item 5: a confirmation.** Please confirm that the project runs no automation that removes custom roles, grants, or buckets.

**Reviewer's question:** *If the setup is done through the Admin API, can we drop Terraform and the setup file in item 3?*

**Reply:** No. Terraform creates the bucket on both routes. In the Claude Console route, the bucket is created with Terraform and then connected in the Console. In the Admin API route, the API registers the bucket first and activates it at the end, and the step between them uses a Terraform file that still comes from the Claude Console.